**Missing final telemetry batches after a developer switches gateways**

A collector may never receive the last batches from a Claude Code session if the developer logged out of the Claude apps gateway or moved to another gateway. In either case Claude Code stops exporting to that collector and drops what remains unsent. This behavior belongs to direct export, the mode available on v2.1.265 and later clients that a gateway managed policy enables by naming the collector in `OTEL_EXPORTER_OTLP_ENDPOINT`.